WSL2 users who found that no browser opened during Claude Code login can have their Windows browser launch on the next attempt. Claude Code needs the path to that browser, supplied through the shell environment before `claude` runs. For Chrome, the two commands look like this:

```bash
export BROWSER="/mnt/c/Program Files/Google/Chrome/Application/chrome.exe"
claude
```

The variable that carries the path is `BROWSER`.